**Troubleshooting: Scheduled Claude Posts That Nobody Remembers Requesting (Claude Tag)**

**Symptom.** Claude posts in a channel at regular times although no one has mentioned @Claude, and the colleague who might have asked for it is gone.

**Cause.** The posts most likely come from a routine, which is recurring work that Claude Tag runs on a schedule. A routine keeps running after the person who set it up leaves the channel, and it also keeps running after that person leaves the organization.

**Who can fix it.** Anyone in the channel. Routines belong to the channel, each one posts there for everyone to see, and any member can list or change them. The original requester is not needed to pause or stop one.

**Step 1: See what is scheduled.** Send the short command:

```
@Claude !scheduled
```

Asking in words does the same job: "@Claude what routines do you have set up in this channel?"

**Step 2: Decide what should happen to the routine.**

- *It is still useful but needs adjusting.* Describe the change to Claude in plain language.
- *It should be silent for a while.* Describe the pause, for example "pause the Monday digest until I say I'm back."
- *It is no longer wanted.* Name the routine and tell Claude to end it, for example "stop the Friday status."

**Related symptom.** You created a new routine and are unsure that it was set up the way you meant. Use either listing message from step 1 and compare what Claude shows with what you intended. If they differ, describe the change you want.